Gareth watches spending for an engineering group that works in one large repository. A developer posted a single rerun comment on a pull request, and Gareth sees more than one run charged for it.

The comment was a Claude Approvals command that reruns one classifier, meaning Code Review or a custom classifier that the approval policy uses:

```
@claude approvals rerun repo/change_risk
```

Naming one classifier doesn't guarantee one run. A single `@claude approvals rerun <classifier>` comment can start more than one, such as when `.claude/classifiers/` folders in several subdirectories each define the named classifier. Each of those runs is billed.

In Gareth's repository, several service directories have their own `.claude/classifiers/` folder defining that classifier, which fits the charges he saw. He tells developers to check how many folders define a classifier before rerunning it.